**Two developers discuss a quiet screen in their Claude API app**

Priya and Tomas maintain a research helper on the Claude API. It calls tools in a loop and uses thinking, which lets Claude reason before answering. Testers complained that nothing appeared on screen while Claude worked.

Tomas suggested a spinner. Priya had another option: stream the response, show a summary of Claude's thinking as it comes in, and then show the answer. Testers would have something meaningful to read during the wait.

He asked whether visible reasoning would raise their costs. She said it would not. Thinking tokens are billed as output whether or not the response shows them, all `display` values cost the same, and the writing of the summary is free.

"Then what do we get if we set nothing?" he asked. Priya replied that the thinking configuration has display defaults, and that they should look up the one that applies to them before designing the screen. She added that certain limits apply to requests with thinking, which was a second thing to check.

Tomas turned to the tool loop, where the app runs a tool that Claude calls and returns the result in a new request. Priya confirmed that thinking works there, and that the loop gives the application thinking blocks to pass back to the API. Rendering a summary for the tester was one job, and returning the blocks was another.

His last question concerned their token meter. She noted that a stream delivers `output_tokens_details`, which holds `thinking_tokens`, only in the final `message_delta` event. She also pointed out that `max_tokens` limits thinking and text together, and that each request of the loop has its own limit.